An engineer at a video captioning service applies one signature rule to both fresh and archived summaries of Anthropic's access records, and is unsure whether old copies must satisfy today's keys.

The Access Transparency transparency log (beta, read through the Compliance API) treats these summaries, called checkpoints, differently by age.

A newly fetched checkpoint needs a valid signature from every required key, meaning the keys selected from Anthropic's Published key fingerprints table for the fetch date. For each key, the verifier finds the signature line named for the organization's origin (`axt.anthropic.com/<your organization UUID>`) whose first 4 decoded bytes equal the key's `key_hash`. It verifies the remaining bytes with that key's `public_key`.

A checkpoint saved earlier has a lighter test. It needs only one valid signature, from a key that was signing when the engineer saved it.